Hand-written type definitions are unnecessary for a Claude Managed Agents (beta) agent that runs dynamic workflows, provided the installed SDK is recent enough. In TypeScript, the configuration to be typed looks like this:

```typescript
multiagent: { type: "multiagent_20261001", workflows: { type: "enabled" } },
```

The release that introduces dynamic workflows covers this object and all of the `workflow_run.*` events with types of its own; Python projects need 1.13.0 or later to get them. In both languages, the type to look for when annotating the block is `BetaManagedAgentsMultiagent20261001Params`.